**Q: Short version, please: what can't Claude Platform data residency do yet?**

There are currently three limitations.

1. **Rate limits are shared across all geos.** Sending some requests with `inference_geo: "us"` and others with `"global"` doesn't give each group its own limit.
2. **Inference geo has two values.** This setting controls where model inference runs, and it accepts only `"us"` and `"global"`.
3. **Workspace geo has one value and is permanent.** This setting controls where data is stored at rest and where endpoint processing, such as image transcoding and code execution, occurs. The only available value is `"us"`, and it can't be changed after the workspace is created.